A ski resort's lift-pass app has no login screen of its own. It opens the resort's website, where guests can pick the Claude button, and the developer needs a safe way to get the result back into the app.

With Sign in with Claude (beta), that login page must act as the app's OAuth server, as RFC 8252 describes. The app sends its own `state` and code challenge. The page passes back only a single-use code, and only by redirecting to a registered URI that the app receives on the device. That URI must match exactly, except for the port of a local URI. Should an HTTPS URI open in a browser instead, its server discards the code and redirects to an error page. On return, the app checks `state` and redeems the code with its verifier.